Each time an API key changes, a video-captioning service tears down its long-running agent job and starts over, on the assumption that a live job keeps whatever secret it began with.

With Claude Managed Agents (beta), that restart is unnecessary. Credentials stored in a vault, the per-user collection a session references, are re-resolved periodically, so a rotation, an archival or a deletion takes effect in running sessions.

The same mechanism covers `injection_location`, the setting on environment variable credentials that controls whether the secret is substituted into request headers, the request body or both. If the service updates a credential with `{"injection_location": {"body": true}}`, the running session picks up the change without a restart, and the updated locations apply to its subsequent outbound requests. Because re-resolution is periodic, the service should not count on the change landing at the instant of the update.